A containerized bot on Zoom's Meeting SDK for Linux needs both its own executable and the SDK's shared libraries in the final image. Two `COPY --from=builder` instructions supply them: one brings `/app/build/meetingBot` into `/usr/local/bin/`, and the other brings `/tmp/lib*.so` into `/usr/local/lib/`. Here `builder` is the earlier stage, which unpacked the SDK in `/tmp` and compiled the app. These copies open the runtime stage of the multi-stage Dockerfile in the partner-built Zoom plugin's Linux scenarios guide, found in anthropics/knowledge-work-plugins.